Suppose you want an agent to explain a codebase, review it, or deliver its edits on a branch where teammates can inspect them. On a self-hosted Claude Managed Agents server, those goals point to attaching a Git repository to the session. When the material is a set of files kept outside any repository, Git is the wrong tool, and moving data in and out of the session is the option to use.